**First steps after archiving a Linked billing operator service account**

Recovery from an archived operator service account (the account that bills a Linked billing app's customers) involves every linked customer. A person with the Admin or Billing role at each customer has to link again, so agree on a time with them first. Then unlink each linked customer in the Claude Console. The unlink endpoint can't do this, because it needs the archived account. Linked billing is a beta feature of Claude Platform OAuth.